**A teammate insists refusals only happen when someone asks for something harmful, so our coding tool on Claude Fable 5.1 can skip handling them. True?**

Your teammate is mistaken. Claude Fable 5.1 runs safety classifiers, and a response from the Claude API can end with this stop reason:

```text
stop_reason: "refusal"
```

The `stop_reason` field reports why the response ended. A refusal can be a false positive, meaning a safeguard triggered on a request that was benign, and ordinary coding requests are among those that can be affected. A product whose users only ask for legitimate programming help can therefore still receive one. Have your client check `stop_reason` on Claude Fable 5.1 responses and handle the `"refusal"` value as a case it expects to see.